**Q: Our firm has a very particular way of writing. Would drafts from Eve Legal just come out sounding generic?**

Eve Legal is set up to avoid that. Law firms hand Eve their document templates because the platform's drafts must sound like the firm wrote them. In Anthropic's case study on Eve, Co-founder and Chief Product Officer Matt Noe said, "We found Claude models, in particular Opus, really give us the style adherence of the law firm." He added, "It's very personalized to the lawyer's style of writing." That finding is Eve's own, and at the time of the case study Claude Opus 4.8 was Eve's production default for its most complex work.